`integrate_cross_system`, from the scvi-tools skill's sysVI reference (bio-research plugin, `anthropics/knowledge-work-plugins`), prepares data in a fixed order. It labels each dataset with its system name, concatenates them with `sc.concat`, keeps only the genes common to all datasets, and copies counts into `adata.layers["counts"]`. It then selects highly variable genes, using the system label as the batch key.

```python
adata.layers["counts"] = adata.X.copy()

sc.pp.highly_variable_genes(
    adata,
    n_top_genes=n_top_genes,
    flavor="seurat_v3",
    batch_key=system_key,
    layer="counts"
)
```